**Describing a monorepo's packages to Claude**

At the top level of a monorepo, a CLAUDE.md file can map every package to its purpose and location in a three-column table:

```markdown
| Package | Description | Path |
|---|---|---|
| `<name>` | <purpose> | `<path>` |
```

Patterns that span packages get a section of their own:

```markdown
## Cross-Package Patterns

- <shared pattern>
- <generation/sync pattern>
```

Together with the monorepo's name, its description and a Commands table, these parts make up the Monorepo Root template that the claude-md-improver skill provides in Anthropic's claude-md-management plugin.